A tech lead named Tomás has five developers sharing one repository. Some remember to ask for a separate reviewer before merging and some forget, so the review habit depends on who is at the keyboard.

Claude Code splits this problem in two. Custom subagents, which are reusable specialists with their own context windows, define who the specialists are. CLAUDE.md files define the rules for when Claude should reach for them. Tomás writes the policy into CLAUDE.md, for example that every code review goes through a read-only subagent. Because Claude reads CLAUDE.md at the start of every conversation, the delegation behavior stays consistent across sessions and teammates, and nobody has to remember to ask for it.